**Q: Do I need separate entries to block web fetch for one domain in chats, tasks and Code sessions of Claude Desktop?**

No, one entry covers all three. For third-party (3P) deployments, Claude Desktop v20.24353.0 (2027-01-05) changed entries of this form in the `disabledBuiltinTools` setting:

```
WebFetch(domain:example.com)
```

Since that release, such an entry applies to web fetch in chats, tasks and Code sessions alike. Replace `example.com` with the domain you mean. If `disabledBuiltinTools` already holds entries like this, expect them to take effect in all three places on devices that have this version.